**I was hunting for a `thread_id` in the response from Claude's message threads beta and can't find what to store. What links one turn to the next?**

The link is the ordinary response `id`. When you send a Messages API request with `"thread": {"type": "create"}` and the `message-threads-2026-08-12` beta header, the API stores the conversation, including Claude's reply, under that response's `id`. Your next request names it in `previous_message_id`. That request returns a response with a new `id`, and the turn after it uses the new one. The value you track therefore moves forward every turn. In the Python SDK, if `latest` is the newest response, the next call passes:

```python
thread={"type": "continue", "previous_message_id": latest.id}
```

Replace `latest` with each response as it arrives.